**Q: How do I link a Claude trace to a specific message batch and see how large the batch was? Some of my batch spans seem to lack an ID.**

Use two attributes on the `anthropic.messages.batches.<method>` OpenTelemetry spans for Message Batches API requests.

`anthropic.message.batch.id` is a `string` with the ID of the batch that the method acts on. For `create`, it is the new batch's ID. It is missing on `list` spans and on a `create` that failed, which probably explains your gaps.

`anthropic.message.batch.request_count` is an `int` with the number of items in the `requests` array. Only `create` spans have it, so read the batch size there.